**Troubleshooting: a Claude Code mod isn't loading**

A mod is a Claude Code plugin made of JavaScript or TypeScript event handlers. These three situations explain common cases of a mod being absent from a session.

**The mod was installed or updated in the shell, and the open session doesn't show it.**
Suppose `claude plugin install token-chart@your-org` ran in a terminal while a Claude Code session was already open. Go to that session and run `/reload-plugins`, which loads the mod. The same step applies after a shell update.

**A sample mod worked yesterday and is gone today.**
Anthropic's sample mods can be tried by cloning the `claude-code-playground` repository and loading a mod's directory with `--plugin-dir`. That flag loads the mod for one session only. To keep the sample, add the clone's `claude-code/mods` directory as a marketplace (the place plugins install from), then install the mod from `claude-code-playground-mods`. Loaded either way, the sample runs with your permissions.

**A sample installed from `claude-code-playground-mods` stopped loading.**
Check whether the cloned repository is still where it was. The `claude-code-playground-mods` marketplace points at your local clone, so moving the clone to another folder or deleting it stops the mod from loading. Decide on a lasting location for the clone before adding its `claude-code/mods` directory as a marketplace.